# How to Clear the Ethical Preconditions for Claude for Law School Clinics

The README for Claude for Law School Clinics, a plugin in Anthropic's anthropics/claude-for-legal repository, says a clinic must confirm four things with its supervising attorney and the school's IT / ethics office before using the plugin on real client matters. Its instruction is "Do not skip this step."

1. **Check the Claude account tier.** Team, Enterprise, Work, Education and individual accounts carry different guarantees about retention, training use and subprocessor handling. Find out which data retention and training policies apply to the clinic's account.

2. **Confirm client consent and disclosure practices for AI-assisted work.** Do so per ABA Formal Opinion 512 (2024), your state bar's AI guidance if there is any, and Model Rules 1.1, 1.4, 1.6 and 5.3. Decide whether and how the clinic discloses AI use to clients, and document the decision.

3. **Settle how privileged and confidential material is handled.** Answer what gets pasted into sessions, where outputs are stored, who has access, how long material is retained and how student turnover affects access.

4. **Look for heightened-confidentiality practice areas.** The README names immigration, criminal defense, domestic violence, and some family and civil rights matters as requiring additional safeguards. Decide whether the plugin is appropriate for those case types at all.

Next, record the answers in the plugin's cold-start interview, the professor's one-time clinic configuration:

```
/legal-clinic:cold-start-interview
```

The interview captures these decisions as Part 0, before any other configuration takes place.